A `tool_result` sent after a tool search turn in the Claude API answers one thing only: Claude's `tool_use` call to the tool it discovered. It goes in a user message, as in standard tool use. The search call is a `server_tool_use` block with an ID beginning `srvtoolu_`, and it runs on Anthropic's servers. It must get no `tool_result`, because the API rejects any request that includes one for that ID.